The environment key in the claude-quickstarts self-hosted sandboxes examples for Claude Managed Agents is still minted in the Console. What changed with the move from claude-cookbooks is the environment itself: it is no longer created by hand in the Console, because the agent and the environment are now files created with `ant apply`. Minting the key remains a Console step even though creating the environment does not.